**Q: Budget-minded team here. My instinct is to begin Claude Fable 5.2 at `medium` effort and climb only if needed. Is that the advised baseline?**

The advised baseline is one step higher: `high`. Effort is the Claude API parameter that controls how deeply the model thinks, and Claude Fable 5.2 accepts all five levels: `low`, `medium`, `high`, `xhigh`, and `max`. Anthropic recommends beginning at `high` because most of the model's gain in capability is already present at that level. It is also the API default, so a Claude Fable 5.2 request that specifies no effort runs at `high`. `medium` is a valid setting, and lower levels are an option for easy turns that take too long or cost too much.